**Q: If I only want the top 10 results from hybrid search, does each retriever fetch just 10? And what happens when both return the same chunk?**

Each one fetches 150, whatever `k` you ask for. In the Claude Cookbook guide "Enhancing RAG with contextual retrieval" (September 13, 2024), the Python function `retrieve_advanced` sets `num_chunks_to_recall = 150` and pulls that many candidates from semantic search and that many from BM25 keyword search. A chunk's identity is the tuple `(doc_id, original_index)`, and duplicates are removed with a set before scoring starts:

```python
num_chunks_to_recall = 150
semantic_results = db.search(query, k=num_chunks_to_recall)
ranked_chunk_ids = [
    (result["metadata"]["doc_id"], result["metadata"]["original_index"])
    for result in semantic_results
]
bm25_results = es_bm25.search(query, k=num_chunks_to_recall)
ranked_bm25_chunk_ids = [
    (result["doc_id"], result["original_index"]) for result in bm25_results
]
chunk_ids = list(set(ranked_chunk_ids + ranked_bm25_chunk_ids))
```

A chunk found by both retrievers appears once in `chunk_ids`.